**Dragging on a webpage with Claude's browser use tool**

A drag from one point to another can be done in one call or assembled from parts in the Claude API's browser use toolset (`browser_toolset_20260801`). Press, drag and release together are the job of `left_click_drag`, which starts at `from` and ends at `target`. A custom drag separates the press from the release: holding the left button down is `left_mouse_down`, and letting it go is `left_mouse_up`, used as a pair. Every position in these members is a `CoordinateTarget`, so drags are expressed in coordinates and not in element references.